**SDK header files as the authority for method signatures**

The SDK header files are the authoritative place to verify method signatures for the Zoom Meeting SDK, according to the Linux reference in the Zoom plugin for Claude. The reference attaches two warnings to that advice. Specific methods and types may vary by SDK version, and reference samples may carry outdated method names. Its instruction is to always verify signatures in the headers.